**How tight is the cap on a Claude Managed Agents session? Finance wants to know the worst case if three threads are running when we hit it.**

The budget works as a pre-request gate. Before every model request, the platform checks whether consumed list cost (usage at public list rates) has reached the cap, and pauses that thread if it has. A request that crosses the cap is allowed to complete, so the final cost can exceed the cap by at most one model request per running thread. With three running threads, that is up to three requests.

Async tools are the exception to that bound: scripts and calls still open at the cap can continue and push cost further past it. Describe the budget to finance as a limit on new work, not an exact stopping point.